**Q: Claude Managed Agents: `ant` CLI or SDK? Do I pick one for everything?**

Use both, each for its own job. The recommended split is CLI for the control plane and SDK for the data plane. Agents (saved configurations of model, prompt and tools) and environments (templates for container provisioning) form the control plane. They are relatively static resources, so you manage them with the `ant` CLI as version-controlled files synced by `ant apply`. Sessions, the stateful interactions with an agent, belong to the data plane. They are dynamic, so your application drives them through the SDK, calling `sessions.create()` with the ID of an agent that already exists.